# Design note: where a Claude Desktop setting must be placed

Claude Desktop can receive configuration from a device profile, a local file, a configuration or bootstrap server, or the Enterprise Admin Console. Three settings depend on the channel that delivers them.

**`deploymentMode` belongs on the device.** Added in v4.16336.0 (2026-11-03), this enum has the JSON form `"authentication": {"deploymentMode": "<any|3p|1p>"}`. Only device management or a local configuration file can supply it, and a bootstrap server's value is ignored.

**Retention periods belong where they are already set.** To keep the sessions protected by `sessionRetentionHold`, which v4.16336.0 deprecated, first set all three retention periods to 3650 days in the configuration that sets them and in every per-group policy that sets one. With a configuration server or the Enterprise Admin Console, that means there, not in the device profile. Remove the key only once devices have the new periods.

**A per-user `sshClientPath` needs machine policy and a matching server.** Release v4.4212.0 (2026-10-29) let the value on Windows begin with `%LOCALAPPDATA%\`, read as the signed-in user's local app data folder. It counts only when machine-wide policy (HKLM) itself sets it as a plain string (REG_SZ), an administrator has set `sshTransport: system-openssh`, and Claude runs without administrator rights. Otherwise SSH sessions do not connect. A configuration server, where one is in use, has to repeat this value and `sshTransport`, or the device's values are not used. The user can replace a program in that folder, so that user can get around `sshClientPath` and `sshHostAllowlist`, and the program can see SSH passwords.